**Q: Am I right that the security center in Claude Enterprise checks our setup against a baseline from Anthropic?**

That's right. The security center in Claude Enterprise compares your organization's Claude settings with Anthropic's recommended configuration, so the reference point is the configuration Anthropic recommends. As of Anthropic's December 16, 2026 changelog entry, the security center also shows the security controls for Claude for Microsoft 365, meaning Claude in Excel, Word, PowerPoint, and Outlook. Enterprise admins can review those controls next to the organization's other Claude settings.